Whether an organization's administrators may change or delete an RBAC (role-based access control) Role depends on its kind. A role provisioned by Anthropic is out of their reach for both actions; this is a built-in role. A custom role is open to both modification and deletion by those administrators. The schema of the `anthropic_rbac_role` data source in the Anthropic Terraform provider represents the first kind as `source.built_in` and the second as `source.custom`.